# Welcome note for a new teammate: how our Java service offers tools to Claude

Your first ticket adds a tool to our order assistant, which uses the Anthropic Java SDK, so here is the background.

Tool use is the Claude API feature that connects the model to external functions. When calling a function is appropriate, the reply can contain an instruction to call it, complete with parameters, where plain text would otherwise appear. Every tool is described by a JSON schema that we supply, and those schemas are what the model uses to judge when a tool applies and how to call it. The feature also has a "strict" mode, which makes the model's JSON output follow the schema passed in the input parameters. Choose it when the tool's JSON must match that schema.

In Java, the SDK can build the tool definition from an ordinary class:

```java
import com.fasterxml.jackson.annotation.JsonClassDescription;
import com.fasterxml.jackson.annotation.JsonPropertyDescription;

@JsonClassDescription("Look up the shipping status of an order")
static class TrackOrder {

    @JsonPropertyDescription("The order number")
    public String orderNumber;
}
```

Two mappings apply. The class name, converted to snake case, names the tool, so `TrackOrder` becomes `track_order`. The fields define the parameters, so this tool takes one.

Keep the `static` keyword whenever you nest a tool class inside another class, or else move it to the top level. The SDK turns tool inputs into instances of your class with Jackson Databind (`com.fasterxml.jackson.databind`), and that library is unable to instantiate a non-static inner class. The restriction originates in Jackson, so the fix always lies in how the class is declared.